A general counsel searches a vendor's subscription agreement for the word "training", finds one sentence, and wonders whether that settles how the vendor may use the company's data for AI. The saas-msa-review skill in Anthropic's claude-for-legal commercial-legal plugin says it does not. It calls AI/ML data rights the #1 emerging negotiation point in SaaS contracts and says the issue is structurally more than a one-line existence check.

Instead, the skill has Claude work through a seven-step decision procedure:

1. Explicit grant
2. Implicit grant via policy
3. Anonymization standard
4. Competitive contamination
5. Opt-out scope and durability
6. Output ownership
7. Downstream regulatory chain

Each step is then matched to a position in the team's practice profile. The counsel's single sentence answers, at most, part of that list.